"Not confirmed approved" is the label given to a candidate vendor that does not appear in the plant's `### Approved suppliers` table, which sits within `## Plant context`. Candidates for a supplier RFQ (request for quote) come from three places: that table, matched by commodity with the match stated; fitting vendors from the ERP; and the incumbent, included for comparison. A requalification path accompanies each one. Anthropic's Claude for Manufacturing plugin defines this selection in Step 8 of its `supplier-quote-request` skill.